**Q: I run `ant beta:worker poll --on-work ./launch.sh --max-idle 0 --max-concurrent-calls 4`, yet neither setting has any effect. Why?**

The flags are on the wrong command. In self-hosted Claude Managed Agents (beta), `--on-work` makes the poller call your script for each claimed work item, and in that mode `ant beta:worker poll` ignores both `--max-idle` (how long to wait on an idle session) and `--max-concurrent-calls` (how many tool calls of a session run at once).

Move them to the `ant beta:worker run` command that your script starts:

```bash
# poller
ant beta:worker poll --on-work ./launch.sh

# command started by launch.sh
ant beta:worker run --max-idle 0 --max-concurrent-calls 4
```

Without them, `run` uses the defaults of `60s` and `1`.